A used-car marketplace extracts make, mileage and price from sellers' messages. To push Claude into replying with JSON, the code writes the first character of the answer itself, ending the conversation with an assistant turn that holds only an opening brace. Zoran now has to move the extractor to a newer model.

That technique is called assistant-message prefill. `/claude-api migrate`, the model-migration subcommand of the `claude-api` Agent Skill bundled with Claude Code, includes a prefill replacement step: it converts prefill patterns to structured outputs, a Messages API feature, where applicable. The conversion is therefore not promised for every prefill in a codebase.

```text
/claude-api migrate everything under src/ to the latest Claude Opus model
```

The skill explains what it changes and why as it edits, so Zoran can see which prefills were converted.